**Q: Before I add the Databricks plugin to Claude, I'd like to know whether anything in it runs when events happen, as opposed to when I type a command. Does it have hooks?**

It includes three. A hook runs when a particular event occurs, and each of the Databricks plugin's hooks is named for its event. `SessionStart` runs when a session starts. `UserPromptSubmit` runs when a prompt is submitted. `PostToolUse` runs after a tool call. So the plugin has hooks at the start of a session, at prompt submission and following tool calls. They come alongside the plugin's Databricks skills and its two commands, `/doctor` and `/setup`.